A plant manager picks up a printed report left in a conference room. She wants to know at once which site it covers, what it is for and how old it is.

Pages built to the Claude for Manufacturing artifact style guide all open the same way: the plant or site name, the page's job in one line, and when it was generated. The guide allows no hero and no illustration.

```html
<header class="page-header">
  <div>
    <h1>Data Quality Report</h1>
    <p class="meta">Fairview Plant · Generated Sep 8, 2026 06:12</p>
  </div>
</header>
```

Names for areas and shifts should be the ones her plant already uses. The guide has skills take that vocabulary from the config profile captured by `onboarding`, the plugin's setup skill.